An IT helpdesk agent on Google Cloud Vertex AI needs its tools to change as a ticket escalates. The developer looked at defining tools inside a message (beta `inline-tools-2026-09-15`) and found that Vertex AI is not among its documented platforms.

A second beta reaches further. By-reference tool changes under `mid-conversation-tool-changes-2026-07-01` are documented for six platforms: the Claude API, Claude Platform on AWS, Claude Models on Google Cloud (Anthropic managed), Microsoft Foundry, Claude in Amazon Bedrock (`bedrock-mantle`) and Google Cloud Vertex AI. The inline-tools beta covers only the first four.

For the helpdesk team on Vertex AI, the by-reference beta is therefore the documented one of the two, and the same holds for a team on `bedrock-mantle`. The choice matters under preserved thinking, where replayed `thinking` blocks are checked against the earlier conversation and a changed tool list counts as an edit.